A task budget's countdown measures tokens that Claude has processed in the current agentic loop. It does not measure tokens that the client sends again between requests. For this Claude API beta (header `task-budgets-2026-03-13`), a client that includes the full conversation history in every follow-up request might therefore hold a token count that differs from the budget the model is tracking. The recommended approach is to choose a generous budget and let a model such as claude-opus-5-5 self-regulate against the countdown, without mirroring it in client code.